Closing the books in three days depends on six conditions being in place. Two concern automation: recurring journal entries for depreciation, amortization and standard accruals, and intercompany elimination. Two concern timing: reconciling continuously through the month, and finishing pre-close work such as cut-off and accrual estimates before the month ends. The last two are an empowered team with clear ownership and minimal handoffs, and real-time or near-real-time integration of sub-systems. The close-management skill in Anthropic's finance plugin lists these as its prerequisites for a 3-day close.